**Header removed or certificate untrusted during setup**

Claude Enterprise MCP tunnel setup can fail because of what sits on its outbound path. When the log shows `certificate signed by unknown authority`, start from "Choose what the forward proxy inspects", follow the forward proxy page, and pick the failed-setup case at **Continue the deployment**. When it shows a 404 that isn't `Tunnel not found`, confirm that your images passed release verification and that no header is dropped. A 401 begins with the same header check. The header is `anthropic-beta`, and any forward proxy must pass it.